Before dropping or adding a step in how you screen candidates, confirm that the numbers behind the decision are right. One hand count is the check to run: open your original data export, take one reported figure such as the success rate for the signal that looks strongest, and tally it from the raw rows. This is the recommended test for the signal audit, the workbook tab in which Claude Opus 5.5 reports which of your criteria predict success.